**Q: Where do speed, effort, and inference geo go on a Claude Managed Agents agent? I don't see top-level fields for them.**

They sit inside `model`. In Claude Managed Agents (beta), that field takes two forms. The short one is a model ID string, such as `"claude-opus-5-6"`. The longer one is an object that carries the ID under `id`, with the settings you asked about next to it:

```json
{"id": "claude-opus-5-6", "speed": "standard", "effort": "high", "inference_geo": "global"}
```

Use the string when you only need to name the model. Switch to the object when you want to set `speed`, `effort`, or `inference_geo` yourself.